**Any Opus can advise any Sonnet in Claude Code, and Sonnet can never advise Opus. Right?**

Both halves are wrong. The deprecated advisor, a second model Claude consults mid-task, is matched by version as well as family:

* **Opus 4.7 or Opus 4.8 main:** Fable, Opus 4.7 or later, or Sonnet 5.5 or later.
* **Sonnet 5.5 main:** Fable, Opus 5 or later, or Sonnet 5.5 or later.
* **Sonnet 5.6 main:** Fable, Opus 5 or later, or Sonnet 5.6.
* **Opus 5 or later main:** only Fable or Opus 5 or later.

So Opus 4.8 can't advise Sonnet 5.5, while Sonnet 5.5 can advise Opus 4.8, provided you run Claude Code v2.1.287 or later. Fable models require Fable access.